**A failed prefix check is not always an HTTP error**

Failing the prefix check, Claude Platform's test of the content ahead of returned thinking blocks, might or might not produce a 400 error. The model receiving the request decides which. Unless a behavior is chosen with `prefix_mismatch_behavior`, Claude Sonnet 5.6 returns the 400 error, while Claude Sonnet 5.5 is marked as a possible 400 error. Message Batches API items that leave the parameter unset are an exception and get no error. Defensive code handles both the 400 error and the case with no error.